**My agent on the Claude API sometimes appends dozens of blocks in one turn, and then automatic caching misses. What's going on?**

The prompt cache has a 20-block lookback window for finding the previous cache entry. When a single turn adds more than 20 positions, that lookback can miss the earlier entry. Automatic caching (the top-level `cache_control` field) places just one breakpoint, on the last cacheable block, so it is the wrong tool for such turns. Use explicit `cache_control` markers on content blocks instead.

Count positions carefully before concluding this is your problem. A run of consecutive `tool_use` blocks collapses to one position, and a run of `tool_result` blocks does too, so a turn with many blocks may still occupy few positions.